A documentation lead has just reorganized a batch of reference pages for a Zoom skill: two were moved, one was renamed, one is new, and a feature they mention has been retired. She needs to know what cleanup remains before the change can merge.

Four items in the maintenance checklist of the Zoom plugin's CONTRIBUTING.md (anthropics/knowledge-work-plugins) cover it:

- After moving or renaming docs, update cross-links from the relevant parent `SKILL.md` files, the entrypoints of the skill directories.
- Remove dead links and stale product claims after any refactor or version update.
- Make sure every new markdown file is reachable from at least one parent navigation file.
- Track deprecations and renames explicitly, so that future updates remain migration-safe.

She fixes the parent links, links the new page, deletes claims that no longer hold, and records both the rename and the retired feature.